ThunderID is an open-source IAM project of LF Decentralized Trust. In version 1.0 and later it is listed as Available for both issuing and accepting ID-JAGs, the Identity Assertion JWT Authorization Grants that MCP clients exchange for access tokens in the MCP Enterprise-Managed Authorization extension. ThunderID ships a dedicated Enterprise-Managed Authorization guide, and that guide covers both roles.